An investment committee member suspects that a forecast hides a number inside the code that never appears in the assumptions table. He wants every influential value on one sheet.

The Clinical Trial Forecast skill (anthropics/life-sciences on GitHub) is built to produce that sheet. Its sim_finalize prompt asks Claude for `parameter_metadata.json`, shaped as `{ "<param_id>": {...} }`. It must cover every entry of `params.json`, which includes parameters, failure modes, scenarios and design constants, and also every numeric constant hard-coded in `simulate.py` that affects the result. Each entry gives `display_name`, `description`, `category`, `type`, `distribution` as implemented (for example "logit-normal, median 0.30, 90% 0.18-0.46"), `base_value`, `low` and `high` (the 90% interval or admissible range), `is_key`, `evidence`, `sensitivity` and `code_ref`. The prompt's aim is a table where each entry is self-explanatory.